**Making embedded content from another origin co-browsable**

To get co-browsing working in an iframe served from a different origin, a developer injects the Zoom Cobrowse SDK loader into that iframe; an iframe from the same origin requires nothing extra. The loader creates a global named `ZoomCobrowseSDK` and fetches the SDK script from a URL built around the SDK Key. It appears in the Zoom plugin's `zoom-cobrowse-sdk` skill in anthropics/knowledge-work-plugins:

```html
<script>
const ZOOM_SDK_KEY = "YOUR_SDK_KEY_HERE";

(function(r,a,b,f,c,d){r[f]=r[f]||{init:function(){r.ZoomCobrowseSDKInitArgs=arguments}};
var fragment=a.createDocumentFragment();function loadJs(url) {c=a.createElement(b);d=a.getElementsByTagName(b)[0];c.async=false;c.src=url;fragment.appendChild(c);};
loadJs('https://us01-zcb.zoom.us/static/resource/sdk/${ZOOM_SDK_KEY}/js');d.parentNode.insertBefore(fragment,d);})(window,document,'script','ZoomCobrowseSDK');
</script>
```